**Getting pilot grades in front of a reviewer**

The owner of a Claude-powered app reviews trial grades in an HTML report, not in a chat summary. The `/claude-api build-eval` workflow gets there in two moves. First it saves the few pilot cases as rows in `results.jsonl` and as files named `traces/<id>_rep0.json`. Next it runs the report builder on the flow directory to generate `report.html`. The rows and traces are written under this path:

```
.claude/hillclimb/<flow>/baseline/
```